**Reaching Vertex endpoints with Anthropic's TypeScript SDK**

A TypeScript application that targets the US multi-region endpoint on Vertex relies on support that arrived on 2026-04-03 in release 0.83.0 of `anthropic-sdk-typescript`. The global endpoint was covered earlier, by release 0.58.0 on 2025-08-05. When the need is greater flexibility in how the Vertex client authenticates, the relevant change is the oldest of the three: release 0.56.0 (2025-07-03), which added support for the `AuthClient` interface.